A misspelled or outdated tool name in per-tool settings will not be caught by validation in the MCP connector, a beta feature of the Claude Messages API. The reason is that a Model Context Protocol (MCP) server's set of tools can change, so the API tolerates names that the server doesn't have:

```json
{
  "type": "mcp_toolset",
  "mcp_server_name": "example-mcp",
  "configs": {
    "specific_tool_name": {"enabled": true, "defer_loading": true}
  }
}
```

Even if `example-mcp` lacks `specific_tool_name`, that key causes no rejection. The object whose keys are tool names and whose values are configuration objects is `configs`.